Ingrid is about to review the first Claude Code add-on written by a junior colleague, and she wants a short checklist to hold its slash commands against. Anthropic's plugin-dev plugin has one: the best practices summary in plugin-features-reference.md, part of its command-development skill in the anthropics/claude-plugins-official repository. It says plugin commands should do eight things:

1. Use `${CLAUDE_PLUGIN_ROOT}` for all plugin-internal paths
2. Validate inputs early
3. Document plugin structure
4. Integrate with plugin components
5. Provide helpful error messages
6. Handle edge cases
7. Keep commands focused
8. Test across installations

`${CLAUDE_PLUGIN_ROOT}` is an environment variable, available in plugin commands, that resolves to the absolute path of the plugin directory. The components meant in item four are the plugin's agents, skills and hooks. Ingrid can open each Markdown file in the plugin's `commands/` directory and work down the list.